**Q: Before I copy code from the Zoom plugin's guide on capturing raw meeting video on Windows, which SDK release was it written against?**

The raw video capture guide in the Zoom plugin for Claude, part of Anthropic's knowledge-work-plugins repository, states that it is based on Zoom Windows Meeting SDK v6.7.2.26830. That figure is separate from the minimum versions it lists for individual features: SDK 5.9.0+ for raw recording, 5.11.0+ for raw streaming by a host, 5.12.8+ for raw streaming by a non-host, and 5.13.5+ for requesting local recording permission. The guide covers raw video in YUV420 (I420) format and raw audio in PCM format.